A shift lead reads the overnight message on his phone while walking in. He needs to know whether the screen in the meeting room shows today's numbers or yesterday's, and he has no time for a long document.

The morning-plant-pulse skill in the Claude for Manufacturing plugin ties its wording to evidence. It tells Claude to say "updated" only when publishing the Operations Command Center dashboard returned a URL in that same run. If Claude cannot publish, it saves the page to `pulse-output/` and says "the dashboard was not updated."

The reply itself is a summary of about 150 words that names the page. The full page goes into the reply only if nothing could be written. The shift lead can read the short message and tell from those words whether the dashboard is current.